TTFT as defined for Claude latency work in `/claude-api latency-optimize` does not stop when thinking begins. The abbreviation stands for time to first output, and the output in question is the first text or tool call that comes after any thinking. Whatever time a request spends on thinking is therefore inside the measurement. The workflow also calls this quantity time to first visible output, and the two names refer to one metric.